**Halfway through a Claude Managed Agents session I realized I'd mounted the wrong GitHub repo. Can I swap it out on the live session?**

You can't. In Claude Managed Agents, repositories mounted as `github_repository` resources stay attached for the lifetime of the session. To change which repositories are mounted, whether by adding, removing or replacing one, create a new session and give `sessions.create()` the `resources` array you want. What you can change on a running session is a mounted repository's `authorization_token`, the GitHub Personal Access Token used for git access, through `client.beta.sessions.resources.update(resource_id, {session_id, authorization_token})`. That call rotates the credential and leaves the set of mounted repositories as it was.